**Clicking a tier in Claude's gift pyramid**

Clicking a tier in the interactive gift pyramid that Claude draws in the Claude app brings up a comparison for that donation level. Claude sets the tier's prospect requirement (the qualified prospects needed to close its gifts) against a typical pipeline for an organization of the user's size. It names the gap between the two and describes the two or three ways that fundraising campaigns usually close it.